While tidying an older TypeScript agent, Lucas finds an environment setting that a former colleague added to let Claude run JavaScript. He also sees tool calls with a matching name in recent transcripts and assumes they are the same thing.

```typescript
options: { env: { CLAUDE_CODE_REPL: "1" } }
```

Two different tools have shared the name `REPL`. The current Claude Code `REPL` tool runs the JavaScript that Claude writes in Code Mode. The setting Lucas found belongs to the other one: through Claude Code v2.1.274, `CLAUDE_CODE_REPL=1` in the TypeScript Agent SDK's `env` option turned on an earlier, experimental tool that was also called `REPL`.

Lucas should check which Claude Code version his agent runs. The variable's role of enabling the experimental tool applied through v2.1.274, so he shouldn't read it as the switch for the Code Mode tool.